**Q: Is Dispatch still available in Claude Cowork? I heard about it a while back and want to start using it.**

No. Dispatch has been retired, so it is not something to start using or to plan your work around. It was a limited beta feature associated with Claude Cowork that let you message Claude from your phone and have it work on your computer.

If you used it during the beta, your Dispatch memory and chats don't move unless you choose to move them. The support article "What happened to Dispatch in Claude Cowork" (https://support.claude.com/en/articles/13947068) explains how to keep them and where to work next.